Dmitri is building an internal lunch-ordering bot for his office's Zoom chat. It should react when someone types a slash command, clicks a button or posts in a channel, and he wants to know how to attach his code to those moments.

In Zoom Rivet, this step is registering listeners, meaning handlers that run when an event arrives. The rivet-sdk skill in the partner-built Zoom plugin (anthropics/knowledge-work-plugins) shows the generic form, which takes an event name and a handler:

```
webEventConsumer.event("event_name", handler)
```

The skill also names shortcuts that can be used where available: `onSlashCommand`, `onButtonClick` and `onChannelMessagePosted`. These line up with Dmitri's three triggers. Since they exist only where available, he should check that his module offers them, and use the generic `webEventConsumer.event` call for events that have no shortcut.